While writing a runbook for a sports-recap generator, a developer reaches the step "remove the bad revision of our recap skill" and notes `skills.delete` as the permission it needs. The guess is natural and wrong.

In Claude Models on Google Cloud (Anthropic managed), a skill has versions, and both creating and deleting a version fall under the Google Cloud IAM permission `skills.update`:

| Permission | Routes |
| --- | --- |
| `skills.update` | `POST /v1/skills/{skill_id}/versions`, `DELETE /v1/skills/{skill_id}/versions/{version}` |
| `skills.create` | `POST /v1/skills` |
| `skills.delete` | `DELETE /v1/skills/{skill_id}` |

`skills.create` and `skills.delete` authorize only the routes for the skill itself. The runbook should name `skills.update` for removing the bad version and for adding its replacement. Of the predefined roles, `roles/claude.admin` and `roles/claude.user` hold all three permissions, and `roles/claude.viewer` holds none, so whoever follows the runbook needs at least `roles/claude.user`.